# How to Run the Pitch-Deck Skill's Verification Checklist

The file calculation-standards.md belongs to the pitch-deck skill of the Pitch Agent plugin in Anthropic's anthropics/financial-services repository. It is meant for verifying values that arrive already calculated in source data, before a template is populated. Run its four-part checklist before using any such value.

1. **Verify the formulas.** Projections should use `PV × (1 + r)^n`, where PV is present value, r the compound annual growth rate (CAGR) and n the number of years. Multiples should be enterprise value (EV) ÷ metric, growth rates need the correct base year in the denominator, and percentage shares should sum to about 100% where that applies.
2. **Verify the inputs.** Match base-year figures to source documents and growth rates to the stated methodology. Recount n, and keep currency and units consistent ($bn vs $m).
3. **Verify the outputs.** Compare your result with the stated figure and investigate methodology differences if they disagree. Confirm that rounding is consistent and that nothing is off by an order of magnitude.
4. **Verify the consensus** (a figure combined from several estimates). Every estimate belongs in the range calculation, outlier exclusion must be documented, midpoints must be averaged correctly, and bounds must be the true min/max or a documented subset.

Three outcomes count as red flags. A projection more than 5% away from the stated figure likely reflects a different base year, a different CAGR or rounding. A differing multiple likely reflects another metric definition, such as LTM (last twelve months) vs. NTM (next twelve months) or Revenue vs. Net Revenue. A differing consensus likely means data points were excluded or outliers were treated differently.

For unresolved cases the file's instruction is: "Note the discrepancy in a footnote and show your calculation methodology."